**I'm drafting our AI policy. Surely the responsible approach is to treat any AI-assisted work as suspect until proven otherwise?**

That approach works against the goal, and organizations should avoid policies that treat AI use as inherently suspect. What you want is responsible use, and responsibility requires honesty. A culture that penalizes honesty won't get responsibility either.

Consider the effect on AI diligence statements, the disclosures in which people describe how AI contributed to their work and take responsibility for the result. These statements depend on people feeling safe enough to write them. If disclosing feels risky, staff either give up AI or stop being honest about using it, and transparent use is better than both.